Five of Luis's fifth graders are still learning English. Each evening he writes tomorrow's plan at the kitchen table, then goes through it a second time to add help for those students. He also has a forty-minute commute in which no planning gets done.

Claude for Teachers can do the drafting during that drive. In a scheduled daily coaching routine, such as one that runs every school day at four, Claude reads the day's lesson from the teacher's TeachFX recording and reports what worked and what to adjust. It also drafts the next day's plan with supports for English language learners built in, so they are part of the draft from the start. Luis sets the routine with one spoken brief, and the work happens while he drives home. The product is free for verified US K-12 educators.